**Similar names, different packages: request options imports in Java**

Two classes with "RequestOptions" in their names appear together when a traced Claude API call gets a conversation ID, and the Anthropic Java SDK keeps them in separate packages. The plain `RequestOptions` comes from `com.anthropic.core`. Its tracing counterpart shares a package with `OpenTelemetryOptions` and `OpenTelemetryContentMode`, and that package is `com.anthropic.core.opentelemetry`.

```java
import com.anthropic.core.RequestOptions;
import com.anthropic.core.opentelemetry.OpenTelemetryRequestOptions;
```